**Can a credential's secret be read from a Claude Tag Bundle listing?**

A secret never appears when the credentials of a Claude Tag Bundle are listed through the Claude API. What comes back is a description of each credential, in descending order of `created_at`, so older credentials follow newer ones. Both behaviors belong to the beta endpoint named List Bundle Credentials, which is called with `GET /v1/organizations/claude_tag/bundles/{bundle_id}/credentials`.